"Tool use with Claude" is the fourth section of the Claude Academy course "Claude with Google Cloud's Vertex AI". Its lessons cover tool functions, tool schemas, handling message blocks, sending tool results, multi-turn conversations with tools, using multiple tools, the batch tool, tools for structured data, the text edit tool and the web search tool. The section ends with "Quiz on tool use with Claude", a 5-minute quiz numbered Quiz 4 of 9.